A message asking Claude to turn a request into a skill (saved instructions for one task) can carry the whole specification. Claude Academy's HR example reads:

```
Turn this request into a skill called first-week-plan. It should ask for the new hire's name, role, location, and start date, build the plan from our onboarding template, the hiring manager's notes, and the leave addendum for that location, mark anything still to confirm, cite the files it used, and list assumptions at the end. It should not send invitations or messages.
```

That text sets the name, the inputs, the source files, the handling of gaps, citations and assumptions, and the forbidden actions.